**Input order of `decode-token`**

`self-hosted-runner decode-token`, the Claude Code runner subcommand that verifies and prints session token claims, accepts the token from three places in a fixed order. A positional argument comes first, the `CLAUDE_CODE_SESSION_ACCESS_TOKEN` environment variable second, and piped stdin third. It belongs to self-hosted environments, a public beta for Team and Enterprise plans. In this example, `TOKEN` is a shell variable of your own that holds a session token.

```bash
"$CLAUDE_RUNNER_CLAUDE_BIN" self-hosted-runner decode-token "$TOKEN"
```